`cma-onprem-migrate` is the migration Job of a self-hosted Claude Managed Agents deployment on Kubernetes that was first installed at 0.15.0 or earlier and sets `earlierNames: true` in the server values file. Documented commands call it `cma-server-migrate`. Under the same setting, the server's Deployment and Service are `cma-onprem` in place of `cma-server`, and each environment's Job is `cma-onprem-environment-<name>` in place of `cma-server-environment-<name>`. Two names are unaffected by the setting: the `cma-server` namespace and the `cma-server-image` image.